Setting `"is_error": true` in a tool result tells Claude that a tool call failed. On the Claude API, the application should pair the flag with an informative error message when it returns the `tool_result` for that call:

```json
"is_error": true
```

Claude typically acknowledges the error and then either tries a different approach or asks for clarification.